Hana manages a forecasting team that uses Claude for Excel through Microsoft Foundry. She wants answers drawn from the team's workbooks, without figures looked up online. Her workaround so far is a weekly reminder asking analysts to switch off the internet lookup themselves.

Her administrator can settle this with the `web_search` slug in `disabled_features`, the Claude for M365 configuration key that turns off individual add-in features. The slug removes the built-in web search and web fetch tools, whose queries are served by Anthropic's search provider. It also removes the user-facing web search toggle. Code execution is unaffected.

As a comma-separated manifest parameter, `disabled_features=web_search` applies to the whole organization. To cover only Hana's analysts, the administrator returns `["web_search"]` as the key's value from a bootstrap endpoint, the service at `bootstrap_url` that supplies per-user configuration.